**Q: What exactly are "skills" in Claude, and do I need a paid plan to use them?**

Skills extend what Claude can do by giving it access to specialized knowledge and workflows. You don't need a paid plan: skills are available on Free, Pro, Max, Ultra, Team, and Enterprise plans. On every plan they depend on code execution, so that capability has to be enabled before skills will work.

They also reach beyond the Claude apps. Claude Code supports skills, and they are available in beta for all API users who use the code execution tool.